Testers of a plant-nursery stock assistant notice that the action for clearing inventory is still available, although the developer meant to switch it off. No request ever failed. The culprit is a misspelling of the server's `clear_inventory` tool:

```json
{
  "type": "mcp_toolset",
  "mcp_server_name": "nursery-mcp",
  "configs": {
    "clear_invntory": { "enabled": false }
  }
}
```

This follows from a validation rule of the MCP connector, the beta Messages API feature for remote Model Context Protocol (MCP) servers. The API accepts a tool name in `configs` that doesn't exist on the server, because a server's tools can change. The misspelled key names no real tool, so `clear_inventory` keeps the system default of `enabled: true`. Correcting the key fixes it. Server names are stricter: `mcp_server_name` must match a server defined in `mcp_servers`.